# Worked example: summarizing three Claude Tag Bundle updates

An admin at a Claude Enterprise organization, with the Compliance API on, edits a Claude Tag Bundle three times through the Claude Tag API (beta). Each edit appears in the Activity Feed as `ccr_agent_proxy_profile_updated`; "proxy profile" is the feed's term for a Bundle.

**Edit 1: two repositories in one GitHub organization.** One gains write access and another becomes read-only. Because a single organization is affected, `github_access_changes` has a single item. The first repository's name is in `repos_added` and its GitHub ID in `repo_ids_added`. The second is reported by ID in `read_only_repo_ids_added`. Changes in the other direction would use `repos_removed`, `repo_ids_removed`, and `read_only_repo_ids_removed`. Before calling the summary complete, the admin confirms that neither `repos_truncated` (write access list cut) nor `read_only_repo_ids_truncated` (read-only list cut) is `true`.

**Edit 2: an `owner/*` entry is added.** This item lists no repositories gaining or losing write access, which could be misread as no change. The change is in the mode fields: `access_mode` is `all`, meaning `owner/*`, and `previous_access_mode` gives the mode before. Removing the entry is read through the same two fields.

**Edit 3: plugins are swapped.** `plugin_ids_added` and `plugin_ids_removed` each top out at 100 plugins. How far to trust them depends on `plugin_ids_incomplete`:

* With a value of `true`, some plugins might be missing. A list may have been cut at 100, or a removed entry may not have been a valid plugin ID. The organization may also use a customer-managed encryption key or have been impossible to check for one, which can leave both lists empty.
* With no value, the event doesn't identify the changed plugins.

The admin reads the Bundle's plugin list for its current contents in either case.